"Remove the first install" is the closing phase of a certificate option change on a Claude Enterprise MCP tunnel, and it begins only when the second install passes the setup page's tool call test. It has four steps:

1. Move any added hosts to the second install.
2. Remove the first install, unless it was removed early.
3. Add back any hosts that were removed earlier.
4. Optionally, on Helm, raise the second install's `gateway.replicaCount` and apply the change.